**What does `host="0.0.0.0"` do in `mcp.run()`? I'd like to test my hosting-ready MCP Python SDK server on my laptop. Should I keep it?**

Leave it out on your laptop. In the MCP Python SDK, `host="0.0.0.0"` opens the MCP server to requests from the network, which a hosted server needs. When the argument is absent, only programs on the same computer can reach the server, so dropping it keeps other people on your network out. Also add `"localhost:*"` to `allowed_hosts`, the list of names the SDK accepts requests for:

```python
from mcp.server.transport_security import TransportSecuritySettings

security = TransportSecuritySettings(
    allowed_hosts=["rooms.example.com", "rooms.example.com:*", "localhost:*"],
)

if __name__ == "__main__":
    mcp.run(
        transport="streamable-http",
        transport_security=security,
    )
```